# Lab notebook: forcing a schema miss for a Go and C# client team

**Aim.** See `schema_enforcement_failed` first-hand. Claude models later than 5.5 can return this stop reason when a structured outputs response doesn't match its JSON schema. It happens rarely, so waiting for a natural case is impractical.

**Method.** Send a short prompt and a raw JSON schema that no JSON can satisfy to a model that returns the stop reason. Here `next` is required and points back to the root through `"$ref": "#"`, so each object must contain another.

```json
{
  "model": "claude-opus-5-6",
  "max_tokens": 1024,
  "messages": [{ "role": "user", "content": "Return a node." }],
  "output_config": {
    "format": {
      "type": "json_schema",
      "schema": {
        "type": "object",
        "properties": { "next": { "$ref": "#" } },
        "required": ["next"],
        "additionalProperties": false
      }
    }
  }
}
```

**Setting to watch.** The token limit must be 1,024 or higher. With less, the request can stop at that limit before the schema failure appears. The Go and C# SDKs call the field `MaxTokens`, while Java and PHP call it `maxTokens`.

**Expected observation.** `content` is empty or holds thinking only, and streaming makes no difference to that.

**Limits of the experiment.**

- JSON that is cut short never appears, so that path stays untested.
- Strict tool calls aren't exercised either.
- Each run is billed like a normal request.

**Warning for anyone copying the schema.** Recursive schemas aren't supported in structured outputs. The Claude API accepts this particular one, and it should be used for this test only.